**How Claude Tag treats install steps in `CLAUDE.md`**

`CLAUDE.md` in a cloned GitHub repository acts as guidance for Claude Tag, followed when Claude starts work that needs it. It isn't a setup step that runs unconditionally. Install instructions therefore work best when phrased as a precondition of the work they support, so that Claude runs them when a task touches that code:

```markdown
Install the SDK before building or running tests.
```

Each session gets a fresh sandbox, so these installs happen again every time Claude works in the repository.